The estate-and-tax-brief skill in Anthropic's Claude for Financial Advisors plugin tells Claude to write the brief to a markdown file first, whether or not every source was reachable. A part whose source was missing carries a placeholder sentence and a pending marker, and questions about the missing data go in chat after the file exists. Only blocking questions hold the file: an unconfirmed household identity, a book-of-record question that an overlapping read is waiting on, or two systems contradicting each other about present-day titling or beneficiary fact. Each is asked as soon as it arises.